Generating, executing and resuming are the actions named in three workflow tools: `platform_core_generate_workflow`, `platform_core_execute_workflow` and `platform_core_resume_workflow_execution`. Two more refer to workflow executions by status or by list, namely `platform_core_get_workflow_execution_status` and `platform_core_list_workflow_executions`. Together they are the five workflow tools with the `platform_core_` prefix in Elastic Cloud Serverless, the Claude marketplace plugin that connects Claude to an Elastic Cloud Serverless project.